A projected ServiceAccount token is what the setup component presents when Claude Platform MCP tunnels (research preview) are installed by Helm with programmatic access. For that exchange to work, two things must exist first: a registration of the cluster's OIDC issuer, and a Workload Identity Federation rule. The chart learns which rule to use from `api.wif.federationRuleId`, and which organization from `api.wif.organizationId`:

```yaml
api:
  wif:
    federationRuleId: "fdrl_..."
    organizationId: "00000000-0000-0000-0000-000000000000"
```